**What keeps the cookbook's tool search loop from calling Claude forever?**

A turn limit does. In the Claude Cookbook recipe "Tool search with embeddings" (November 24, 2025), the Python function that drives the conversation takes a `max_turns` argument with a default of 5 and loops over a fixed range:

```python
def run_tool_search_conversation(user_message: str, max_turns: int = 5) -> None:
    messages = [{"role": "user", "content": user_message}]
    for turn in range(max_turns):
        ...  # one claude_client.messages.create call per turn
```

Each turn makes one request, so the function calls Claude at most 5 times by default. It can stop sooner, since a response whose `stop_reason` is `"end_turn"` breaks out of the loop. `max_turns` belongs to the recipe's function, so you can pass another value, as in `run_tool_search_conversation("What's the weather like in Tokyo?", max_turns=8)`.